**Why the amount of thinking can change after a move to Claude Opus 5.6**

An identical setting can produce a different amount of thinking on Claude Opus 5.6 than it did on Claude Opus 5.5. Both models offer five effort levels with matching names, yet the levels aren't equivalent from one model to the other. A level tuned for the older model should therefore be retested by comparing several levels on the application's own tasks. The recommended starting point is the effort default that the two models share, `medium`.